**Q: We set up in-app Entra ID sign-in for Claude Code, and developers get `Microsoft Entra ID refused the sign-in (AADSTS7000218)`. I've been through the Enterprise Admin Console and can't find what to change.**

The setting to change is in your Entra app registration. Claude Code shows this message with the `device-code` flow, in which the developer enters a code from Claude Code on Microsoft's page in the browser. That flow requires **Allow public client flows**.

To fix it, open the app registration, go to **Authentication**, and set **Allow public client flows** to **Yes**. Developers sign in with `/login` in Claude Code, or with `claude auth login --organization-gateway` in a terminal if they use VS Code.